# Design note: the analysis pipeline behind Anthropic's 2026 discernment report

**Context.** "How people check Claude's work", an Anthropic Education Report dated 2026-09-10, drew on interviews with Claude Academy participants. The material had two shapes: open-ended stories about real work with Claude, and a structured survey module. Each was handled differently.

**Decision 1: keep partial interviews for the stories.** All 129 transcripts went into the analysis of open-ended accounts, including unfinished ones, since these often contained a meaningful work story. Survey results could come only from people who got as far as the survey, so their base is n=95–98, varying by item.

**Decision 2: use an LLM for themes and deterministic parsing for the survey.** An LLM performed the thematic coding, assigning themes across the entire corpus against the research questions. For each theme, the exact transcripts behind it were retained so that the result could be audited. The survey module was parsed deterministically.

**Decision 3: put a human check in the loop, then redo the affected work.** The sequence was:

1. A human evaluator reviewed 10% or more of each theme, looking for inconsistent coding.
2. The coding rubric was edited in light of that review.
3. Every dimension that the edits affected was re-coded in full against the revised rubric, not only the reviewed portion.
4. A human again reviewed and analyzed all of the newly coded data sets.

**Remaining limits.** The data is self-reported, and the authors prioritized the walk-through accounts of real work while treating structured ratings as descriptive context. Dramatic failures are likely over-represented in participants' recollections.